**Q: What goes in a SKILL.md body for Anthropic's Small Business plugin, and how long can it run?**

The plugin's skill authoring reference prescribes a title, one or two lines on purpose, numbered steps headed by verb phrases, a "What not to do" section and a "Reference files" list:

```markdown
# <Skill Name>

<One or two lines on what this is for and why it matters.>

## Step 1 — <verb phrase>

<What to do. Explain why where the reason isn't obvious.>

## Step 2 — <verb phrase>

...

## What not to do

- **<The mistake>** — <why it matters>

## Reference files

- `reference/<file>.md` — <what's in it and when to read it>
```

Keep the body under about 125 lines. Further detail belongs in the skill's `reference/` folder, which loads only when needed.